**A pairing session on the Files API in Go**

Two engineers were reading through this snippet, which uses the Claude API Go SDK (1.65.0 or later) to put a file into the Claude Files API with no beta header:

```go
f, _ := os.Open("./upload_me.txt")
defer f.Close()

meta, err := client.Files.Upload(ctx, anthropic.FileUploadParams{
    File: anthropic.File(f, "upload_me.txt", "text/plain"),
})
```

The newer engineer asked why the name `upload_me.txt` appeared twice. Her colleague explained that the two strings do different jobs. The one passed to `os.Open` locates the file on disk. The `File` field itself accepts an `io.Reader`, an interface that supplies bytes, so `anthropic.File(reader, filename, contentType)` is used to attach a filename and a content type for the multipart encoding.

She then wanted to know which part of the result was worth saving. He pointed at `meta.ID`: it is the `file_id`, and subsequent message requests name the file by that value.

"Can a saved ID always be reused?" she asked. He said that it depends on whether the upload set an expiry. This one did not, but a file uploaded with the `ExpiresInSeconds` field has a limited lifetime, and a message request that references the file after it has expired fails.

Her last question was about managing files afterward. He listed the four other methods that sit next to `Upload` on `client.Files`: `List`, `Delete`, `Download` and `GetMetadata`. Before committing, they added a check on `err`, which the short example leaves unhandled.